`created_at.gte`, the Compliance API Activity Feed parameter for the earliest `created_at` to read, is computed at the start of each run of a scheduled Security posture read. The value is in UTC and URL-encoded. It is part of a query that stays the same for the whole run, so every page request carries the same filters and the same `order`.